Grace administers Claude Enterprise for a regional newspaper. One reporter needs to join an access group today, and Grace would like a single terminal command she can paste.

The Claude API's Add RBAC Group Member endpoint adds a User to an RBAC Group, and curl is enough to call it. She sets `RBAC_GROUP_ID` to the group's ID and `ANTHROPIC_API_KEY` to her key, swaps in the reporter's ID as `user_id`, and runs:

```bash
curl https://api.anthropic.com/v1/organizations/rbac_groups/$RBAC_GROUP_ID/members \
    -H 'Content-Type: application/json' \
    -H 'anthropic-version: 2026-10-21' \
    -H "Authorization: Bearer $ANTHROPIC_API_KEY" \
    -d '{
          "user_id": "user_01WxYzAbCdEfGhJkMnPqRsTu"
        }'
```

The command suits Claude Enterprise organizations only. It also depends on the group: membership of one provisioned by an identity provider (source type `"scim"`) cannot be modified via the API.